**Timeline: Salesforce and Anthropic, October 2025 to October 2026**

The dates below come from Anthropic's case study of Salesforce, titled "Re-engineering how a global enterprise builds itself."

**October 2025.** Salesforce named Claude a preferred model for Agentforce 360. At the same time it named Claude the first model fully contained inside the Salesforce trust boundary. Containment here means that Claude traffic stays within virtual private clouds that Salesforce manages, under the security controls Salesforce already has in place. The case study identifies this arrangement as what lets regulated customers in financial services, healthcare, and life sciences run agents on Claude.

**August 2026.** The two companies deepened their partnership with Claudeforce, which brings Salesforce's data, workflows, business logic, and governance directly into Claude. Claudeforce launched with a plugin called Salesforce in Claude. The plugin carries 37 prebuilt sales skills, and with it sellers and agents can reason over the full revenue cycle, automate pipeline updates, and take governed action without leaving Claude.

**Oct 26 2026.** The case study was originally published on this date. It reported that more than 60% of Salesforce's 83,000 employees used Claude. It also reported a rollout then under way: Salesforce was making Claude Code and Claude Enterprise available to all of its developers and knowledge workers, as its preferred AI assistant and productivity tools.